**Q: My card was declined for Claude, so I figure that card is permanently blocked with Anthropic. Is there any point in trying again?**

A retry can be worthwhile, because some declines have temporary causes. Technical issues or network disruptions can sometimes cause a decline on a Claude purchase, and these may resolve on their own, so attempting the same transaction at a later time may succeed. If you have access to another payment method, consider using it to complete the purchase instead. Make sure the alternative is one that Anthropic accepts, such as a credit card or debit card, and not a third-party processor like PayPal or Venmo.